Knowing the cloud vendor doesn't tell a developer which image source types Claude will accept, because offerings from the same vendor differ. Claude Platform on AWS has no source restriction listed, yet Amazon Bedrock and Amazon Bedrock (bedrock-runtime) take base64 alone. Claude Models on Google Cloud (Anthropic managed) has none listed either, while the Google managed offering is confined to base64. The Claude API and Microsoft Foundry are also listed without it. The dividing line is vision's base64-only restriction.